A developer at a podcast hosting company is building an internal form that collects bucket details from the cloud team and forwards them to Anthropic. She needs to know which inputs the form should have.

Four values describe an Amazon S3 bucket when it is registered through the Admin API as External Storage, Anthropic's record of a bucket used for customer-owned storage. That feature of Enterprise Frontier Safeguards (beta) keeps a workspace's Sealed Safety Data in your own cloud account. The values go in the `provider_config` object, which identifies the bucket:

```json
{
  "type": "aws",
  "account_id": "111122223333",
  "bucket_name": "acme-claude-retention",
  "region": "us-east-1"
}
```

For Amazon S3, `type` is `aws`. The `account_id` is the 12-digit ID of whichever AWS account owns the bucket. The other two fields give the bucket's name and the AWS region it is in.